**Walking through one conversation with a solar quoting bot**

A solar installer wants homeowners to ask about battery options while a minutes-long roof shading simulation runs. The developer needs to know the sequence before writing the chat screen.

Async tools in Claude Managed Agents (beta, select models) provide this. Once the session is created with `async_tools` set to `{"type": "enabled"}` and the beta header `managed-agents-2026-04-01`, a typical exchange goes as follows:

1. The app gives the agent the quoting task.
2. The agent starts a script, a short program run on Anthropic's servers, which calls the slow simulation tool.
3. While the tool runs, the app sends the battery question and the agent replies.
4. The tool returns its result to the script.
5. The script gives its output to the agent.
6. The agent answers the app with the quote.

The chat screen should therefore accept replies that arrive before the simulation finishes.